**Encrypted copies in your storage, review by your team**

Under one Messages API arrangement, encrypted copies of an organization's prompts and responses (Sealed Safety Data) are written to storage it owns, and its own staff examine the flagged cases that automated safety monitoring turns up, since Anthropic Human Review is never on. The arrangement provides Zero Data Retention (ZDR) with Claude's most capable models and is limited to eligible organizations. Its name is Enterprise Frontier Safeguards.